**Timeouts, errors and closes during an RTMS signaling attempt**

Silence, a socket error and a closed socket each end a signaling attempt in the Zoom plugin's Real-Time Media Streams (RTMS) bot example (anthropics/knowledge-work-plugins). When `config.connection_timeout_ms` passes without a handshake response, the socket is closed and the promise rejects with "Signaling connection timeout". An `error` event cancels the timer and rejects with that error. A `close` event cancels it too and reports the code and reason:

```javascript
ws.on('close', (code, reason) => {
    clearTimeout(timeoutId);
    reject(new Error(`Connection closed: ${code} ${reason}`));
});
```

All three paths are handled inside `connectSignalingSocket`.